Validation of an `mcp_oauth` vault credential is one of the Claude API calls that a `limited` cloud sandbox in Claude Managed Agents (beta, header `managed-agents-2026-04-01`) already cannot make. The status code depends on the key's owner. A key from the session's organization receives 400. A key from another organization can receive either 400 or 403. Both errors are marked "already fails", so they do not wait for the staged rollout that begins on December 14, 2026.